**One passing test at a time**

Basic login validation first, password hashing second, session management third: this order shows how a request to Claude Code can be split into small chunks that are each testable. At every stage Claude Code implements only as much code as is needed to get a single test passing. The practice belongs to the test-driven development advice in Anthropic's guide on scaling agentic coding, where it is called "Implement features incrementally."